**A notebook cell that seems stuck**

Kwame is building a question-answering tool over his museum's exhibit catalogue. He has split the text into pieces, but the line that turns those pieces into numbers keeps running, and he wonders whether something has frozen.

Some waiting is expected here. Kwame is at step 2 of the RAG (Retrieval-Augmented Generation) flow in the Claude Academy course "Claude with Amazon Bedrock". This step creates an embedding, a numerical vector representation, for every chunk of text with a Python list comprehension:

```python
embeddings = [generate_embedding(chunk) for chunk in chunks]
```

The course's `generate_embedding` function runs once for each item in `chunks`. The step involves multiple API calls, so it takes some time to complete. When it finishes, `embeddings` holds one vector per chunk, ready for step 3, where the vectors go into a vector database.